**Q: How did Vapi pick the model behind Composer, and what did it measure?**

Vapi tested candidates in production. For Composer, its natural-language agent for building voice agents, the team ran experiments across Claude Opus, Sonnet and Haiku alongside models from other providers. Feature flags split live traffic between the models, and the team measured tool success rate, error classes and user-level outcomes. Three criteria mattered most: function-calling reliability, output consistency under tool orchestration, and latency. Cost counted too, but it mattered once those first three were satisfied. Vapi selected Claude for its function-calling reliability.